To save money, Kwame wants his legal-research agent to drop to a less expensive Claude model halfway through a session, whenever the work turns to simple lookups, and then return to the stronger one.

Anthropic's article on agent harness design, published April 2, 2026, advises against that under the principle "Don't change models." The Claude API can cache prompt context so that matching context is billed below the base input price, but caches are model-specific. Switching models during a session breaks them.

When a cheaper model is needed, the article recommends using a subagent, which works on a specific task in its own fresh context window. Kwame can keep his main session on one model, so its cache stays intact, and hand the simple lookups to a subagent running the cheaper model.